The NIH/FDA protocol template in the clinical-trial-protocol skill, part of Anthropic's anthropics/healthcare repository, points to "continuing challenges in achieving clinically relevant demographic inclusion in clinical trials." For that reason it calls it essential to consider the population's characteristics during the trial planning phase. The aim is a trial that can adequately meet its objectives and provide evidence for the total population that may use the intervention, for example elderly and pediatric populations, women, and minorities.